Short on compute, a bioinformatics engineer considers scoring his control proteins with fewer random seeds than the designed candidates received.

The Binder Gauntlet back-tests page (binder-gauntlet/backtests.md) rules that out. Control sequences must go through the screen that the design session used for its panel, unchanged in programs, settings, construct, alignment, seeds and best-of-n rule (how many runs are made and which one is kept). The matching item in the `binder-gauntlet` skill, Part A3, is titled "controls through the identical protocol". On the page's own PD-L1 run, the rule was five seeds per program with the best seed kept.

He then reports the results per program and combined, beside the panel's range, in the Part 3 table format of `rubric.md`.